With an identity-provider ID, a bot-identity ID and a workspace ID pasted into a scratch file, the sole developer of a wedding-seating planner isn't sure how one request should tie them together so that deploys can call Claude.

The request creates a Workload Identity Federation (WIF) federation rule, which lets matching JWTs from an issuer (the registered OIDC provider) mint tokens acting as a service account (the non-human identity). This Python SDK call to the Admin API needs an `org:admin` OAuth token in `ANTHROPIC_AUTH_TOKEN`:

```python
client = anthropic.Anthropic()

rule = client.organization.federation.rules.create(
    name="gha-deploy",
    issuer_id="fdis_01ABCDEFabcdef0123456789XY",
    match={
        "subject_prefix": "repo:my-org/my-repo:ref:refs/heads/main",
        "claims": {"repository_owner": "my-org"},
    },
    target={
        "type": "service_account",
        "service_account_id": "svac_01ABCDEFabcdef0123456789XY",
    },
    workspace_id="wrkspc_01JwQvzr7rXLA5AGx3HKfFUJ",
    oauth_scope="workspace:developer",
    token_lifetime_seconds=600,
)
```

Seven arguments appear. The issuer and workspace IDs are passed directly, while the service account ID sits inside `target` beside `"type": "service_account"`. Here the scope is `workspace:developer` and the token lifetime is 600 seconds.